`output_format=Model` arguments on helper methods, `Raw*` names and `httpx` use unrelated to the SDK are examples of search matches that may rightly remain after an upgrade to `anthropic` Python SDK 1.x. A helper call like this one stays valid:

```python
client.beta.messages.parse(..., output_format=Order)
```

When the searches for 0.x patterns are repeated at the end, each surviving match should have a recorded reason, and legitimate ones need no edit.